**I assumed the Small Business plugin's 1099 example would stop and complain if one of my payment tools wasn't hooked up. Is that how it goes?**

It doesn't stop. In the year-end 1099 worked example of the tax-season-organizer skill, part of Anthropic's Small Business plugin, Stripe is not connected and is simply marked as skipped, while the work continues with the two tools that are available. From QuickBooks, the example pulls each vendor, the total paid from January 1 to December 31, 2024, whether the vendor is 1099 eligible, and whether an EIN or SSN (a taxpayer number) is on file. From PayPal, it pulls the goods & services payments sent in 2024, with the recipient and the total sent.